Questions about where a run stands map to specific calls on the Anthropic Go SDK tool runner created by `client.Beta.Messages.NewToolRunner`. To know whether it has finished, check `runner.IsCompleted()`. For the number of iterations so far, use `runner.IterationCount()`. The whole conversation, delivered as a copy of the history, comes from `runner.Messages()`, while Claude's latest assistant message alone comes from `runner.LastMessage()`.

```go
if runner.IsCompleted() {
	fmt.Println(runner.IterationCount(), len(runner.Messages()))
}
```